**Sensitive data, checkable answers and delegated workflows**

How can a scientist get AI help analyzing sensitive data while keeping that data unshared? What makes an answer verifiable, and how does one request the code, assumptions and sources behind it? Once an entire workflow has been handed over, what test shows that the output deserves trust? Those three skills are the stated learning goals of a beta Claude Academy course, AI Fluency for Scientists.